# What extra accuracy costs on JSON reasoning tasks with Claude Sonnet 5.5

Several techniques raise the accuracy of Claude Sonnet 5.5 on Claude API requests that need a few steps of working out and a JSON answer. Each has a different price. Structured outputs, in the table, means the feature that makes the response text JSON matching your schema. Effort is the setting that controls how much the model thinks.

| Technique | Result | Price |
|---|---|---|
| Structured outputs, adaptive thinking, think-first line at `high` | Accuracy close to `xhigh` | Modest rise in output tokens |
| The same at `low` or `medium` | Better accuracy, still short of `high` | Larger rise in output tokens |
| Structured outputs, adaptive thinking, `xhigh` | Highest accuracy, even without the line | More output tokens than `high` |
| JSON requested in the prompt, adaptive thinking, `xhigh` | JSON alone nearly every time | Total output tokens about equal to `high` |
| Two requests, one for the answer and one for the JSON | High accuracy and JSON compliance in testing | Very high cost and latency |

The think-first line goes at the end of the system prompt:

```text
Think the problem through before you answer.
```

The fourth row costs little extra because the working changes location. Without structured outputs, `xhigh` moves it out of the response text and into the thinking.

Failed attempts belong in the budget as well. With structured outputs at `low` and `medium` effort, Claude Sonnet 5.5 occasionally thinks until it hits `max_tokens`, something that almost never occurs at `high` and above. A response with `stop_reason` `"max_tokens"` counts as a failure and gets a retry, even when its text contains valid JSON. Choose a `max_tokens` value that covers the thinking and the JSON, and cap it at what one attempt is worth to you.